**Mermaid diagrams in the Claude Code VS Code extension**

Mermaid is a text format for diagrams, and Claude can write flowcharts and other diagrams in it. The extension displays these as drawings instead of code when the **New Look** setting is turned on. Drawn diagrams also require version 2.1.334 or later of the VS Code extension.